**Can I run the Claude apps gateway on Lambda? We prefer serverless.**

Lambda won't work, and neither will Cloud Functions. The Claude apps gateway is a long-running HTTP server, which rules out both.

Cloud Run is a serverless option that does work, on one condition: keep an instance running by setting

```yaml
min-instances: 1
```

That setting avoids cold OpenID Connect (OIDC) discovery on a first request. OIDC discovery is the lookup of your identity provider's configuration, which the provider serves at `/.well-known/openid-configuration`. If Cloud Run isn't available to you, deploy the gateway the way you run other stateless services, such as a Kubernetes Deployment.